A release engineer is asked by a hospital customer what a vendor can do about safety before code ever reaches a ward. He looks for how another healthcare software maker answers.

In a Q&A with Anthropic, Seth Hain, SVP of R&D at Epic, said that because Epic works in healthcare it takes "do no harm" seriously, and that this starts with its own development pipelines. He described two parts. One is understanding how to improve the level of quality of the code as it goes out the door. The other is learning how to use new capabilities, such as skills and MCP servers, to carry out additional checks that Epic could not do before. Hain presented this as one of several layers of trust in clinical AI, alongside understanding clinicians' needs and letting organizations evaluate and monitor AI.